**Does `{}` work for the tool search tool too?**

*I've been declaring Anthropic's built-in tools in Go with empty literals for a while, so I did the same for tool search on the Claude API. Anything different there?*

Yes, tool search needs one field set. Most Anthropic-defined tools in the Anthropic Go SDK have a `constant.*` `Type` whose zero value marshals correctly. On `ToolSearchToolRegex20251119Param` and `ToolSearchToolBm25_20251119Param`, `Type` is a string enum, and you must supply it. Each variant has its own constant:

```go
regexSearch := anthropic.ToolSearchToolRegex20251119Param{
    Type: anthropic.ToolSearchToolRegex20251119TypeToolSearchToolRegex20251119,
}

bm25Search := anthropic.ToolSearchToolBm25_20251119Param{
    Type: anthropic.ToolSearchToolBm25_20251119TypeToolSearchToolBm25_20251119,
}
```

As with other tools, wrap the one you use in `anthropic.ToolUnionParam` with its matching `Of*` field before adding it to `Tools`.